**The initial estimate for a latency search**

The initial estimate is the first price given for a measured latency search, an eval-based comparison of many speed changes on a Claude API workload. It begins with fetching the current Models Overview and Pricing documentation. Since nothing has run at that point, token counts come from the project's logs or its code. The result is presented as a range, and it is stated plainly that the range is an estimate.